**Fewer approval requests for files in Chat**

As of Claude Desktop v2.110.0 on 2026-09-15, Chat in third-party (3P) deployments no longer requested approval in two situations: when Claude returns a file it made, and at every step of analyzing an attachment while `chatAdvancedFileAnalysisEnabled` is on. This brought Chat in line with Cowork, and approval for connector actions was left in place. An administrator who prefers the step-by-step prompt, in Chat as well as Cowork, adds the following to `builtinToolPolicy`:

```
"Bash": "ask"
```